`notifications/resources/updated` and the `list_changed` family are existing Model Context Protocol notifications. Each one reports only that a URI or a list changed. They take no subscription arguments, define no payload schema and carry no payload. As a result, they can't express a statement like "a P1 incident was created for service X". The MCP Events extension, in Beta, can express it, since its subscriptions take arguments and its events deliver data.